**Finding out why a GPU pod never starts**

To learn why a design job's pod is not being scheduled, inspect it before its deadline passes, while its state is `Pending`, with `kubectl --context <ctx> -n <ns> describe pod <pod-name>` and read the Events. The likely answers are an exhausted namespace quota, a selector or toleration that fits no node, or a lack of free GPUs of the chosen type. Depending on which applies, request fewer GPUs simultaneously, wait for quota, or edit the selector or tolerations in the settings file `TOOLS.md`. Binder Gauntlet's cluster guide in anthropics/life-sciences lists this as the `Pending`-then-`DeadlineExceeded` symptom.